For row counts, the `/explore-data` skill in Anthropic's Data Analyst plugin gives what it labels a "general pattern". The skill's other three schema discovery queries (table listing, column details and table sizes) are marked as PostgreSQL, but this one is not. It counts one table at a time, so covering all tables means running it once for each, with the real name in place of `table_name`.

```sql
SELECT COUNT(*) FROM table_name
```